**Two file rules that never fire**

Ines, a technical writer, wants to control when Claude Code may change one file and look at another. She writes two permission rules, naming the tools that sound closest to those actions, but neither rule has any effect.

A permission rule names a tool and can put a path in parentheses. In Claude Code, `Write(<path>)` never matches and must be written as `Edit(<path>)`, while `Glob(<path>)` never matches and must be written as `Read(<path>)`. Either mistake produces a configuration warning: `Write(<path>) never matches · use Edit(<path>)` or `Glob(<path>) never matches · use Read(<path>)`.

Ines keeps her paths and swaps the tool names:

```
Write(docs/changelog.md)  ->  Edit(docs/changelog.md)
Glob(docs/outline.md)     ->  Read(docs/outline.md)
```